**Design note: planning an eval for tuning an agent's instruction file**

*Goal.* We will hillclimb the instruction file of our Claude agent, meaning that an analyzer will study train-set results over several rounds and propose edits. This note records how the eval behind that work is planned.

*Sizing.* The number of cases and the number of reps per case both determine the noise floor, the level of chance variation on the target metric. We therefore treat them as one budget and settle both while sizing the case set. Reps will not be left as a later decision.

*If the floor turns out too large.* We will work through the remedies in order of cost. Extra reps come first, since they are the cheapest option and a paired design stretches them further. Extra cases come second. Third is a move from a binary metric to a pairwise or continuous one. The last option is to trim to the discriminating cases during iteration and finish with a confirmation run on the full set.

*Baseline agreement.* After the baseline run, we compare the train mean with the test mean. They must agree within noise, and we re-draw the split before round 1 if they do not. The analyzer remains free to direct its attention to the failures inside the randomly drawn train set.

*Wiring test.* The score is meant to depend on the instruction file, so we verify that it does. With the file disabled, the score has to drop. With the file enabled, the transcripts have to show it engaging. Little movement either way would tell us that the eval is not measuring the file we plan to edit.